`hostContext.availableDisplayModes` lists the display modes that Claude offers to an MCP App view, one rendered instance of the app's UI. A requested mode must be in this list, so check it before showing your own button. Claude lists `inline` and `fullscreen`, but only `inline` where views can't leave the conversation, such as a chat in its own Claude Desktop window. This TypeScript uses the MCP Apps SDK, with `app` as the view's `App` instance and `expandButton` as a button in its HTML:

```ts
const context = app.getHostContext();
const canExpand = context?.availableDisplayModes?.includes("fullscreen") ?? false;
expandButton.hidden = !canExpand;
```